**One notice for two model families**

A single deprecation notice from Anthropic can cover more than one family of models. The notice dated September 4, 2024 did so: it went to developers using either of two families and concerned a common retirement date of November 6, 2024 on Anthropic-operated platforms such as the Claude API. The families were Claude 1 and Claude Instant. A developer relying on both had just one deadline to track, after which requests to any of those models failed.